`last_sync_read_sha`, a read-only string on items of the `anthropic_beta_plugin_marketplaces` data source in the Anthropic Terraform provider, is the commit read by the last synchronization attempt that reached the repository. It is recorded whether or not the content was then accepted; `sync_status` reports that outcome. An attempt ending `failed_auth` or `failed_transient` leaves it unchanged. It is null until an attempt has first read the repository, and for a plugin marketplace not synchronized from a repository.